**Q: For Docker Compose, I figured I'd find-and-replace every dotless hostname with its full name before upgrading self-hosted Claude Managed Agents from 0.17.0. Any exceptions?**

Yes, three places. A dotless name such as `proxy` stops resolving after an upgrade from 0.17.0 or earlier, but you should keep it when it appears in:

- an `issuer_url`
- a vault credential
- a URL that an existing session uses

Tokens and credentials depend on the name there. In `docker-compose.yml`, map it to its address under `extra_hosts` for the `cma-server` service, and add the same mapping to any `cma-egress` service.

Your find-and-replace is correct for the rest: any other dotless name for an outside host should become its fully qualified name.